**Q: I pulled connector numbers for a day last week, pulled the same day again this morning, and they're slightly different. And asking for today gives me an error. Is something broken?**

Both behaviors are expected from the Claude API's beta Get Connector Usage endpoint, `GET /v1/organizations/analytics/connectors` (Claude Enterprise plan, API key with the `read:analytics` scope). Data is typically available with a 1-day lag, though the lag varies by query. When you request a date that is too recent, the error message names the latest day that is available, so you can retry with that one. After a day's figures first appear, they may still be revised by a few percent over the following days, which accounts for the small difference you saw.